**Where political bias in AI models comes from**

Political bias, meaning a model's tendency to favor one political perspective over another, can come from the way AI models learn. Anthropic, the developer of Claude, explains that models learn by reading huge amounts of text from the internet, including news articles and opinion pieces. From that giant body of information, a model might pick up a pattern that tilts it toward one side of an issue or the other.